An architect at a phone retailer plans to run a shopping assistant on Anthropic's hosted agent platform. Her tool server serves thousands of shoppers, and she needs it to tell one from another.

The backend guide for Claude Commerce Agents (GitHub repository anthropics/commerce-agents) covers this case for Managed Agents. There the platform holds one credential per MCP server in a vault, and the business's own MCP server derives the customer from the authenticated request. She can carry a per-customer identity in either of two ways. One is a separate vault credential for each customer session. The other is a signed claim that her company's gateway verifies on each request. Both fit the repository's wider rule that no tool argument carries a user id.